**Key theft and key misuse by a malicious script**

Sending a key to an outside host is one danger, and spending it to read the orders of every customer is another. Both can follow when an agent is fooled into executing a script in its sandbox. Claude Managed Agents (beta) pairs this risk with three controls that reduce it without eliminating it: approvals for risky actions, limited networking for the environment, and credentials in vaults, whose secrets stay outside the sandbox.